How many times will the executor model ask for advice in one conversation? Estimate that before the first request when using the Claude API's advisor tool (beta). One or two consultations do not repay the cost of a cache write, about three do, and more than that saves money, which favors long agent loops over short tasks. The estimate has to come first because changing course later is costly. A mid-conversation switch produces cache misses, and it modifies `tools`, an edit that can bring a 400 error on the following request. The setting being decided is the `caching` field on the tool definition.